A product engineer builds a support bot with the Agent SDK for Python and wants to test how Claude closes a session on request. She has seen it happen in her terminal, but the bot's session never offers it.

The feature she saw is Claude Code's EndConversation tool, and it isn't available in sessions run through the Agent SDK's Python or TypeScript packages. It is likewise absent from non-interactive `-p` runs, GitHub Actions, and cloud sessions.

The provider can rule it out as well. The tool isn't available on Amazon Bedrock, Claude Platform on AWS, Google Cloud's Agent Platform, or Microsoft Foundry, nor in sessions signed in through a cloud gateway. To see it, she needs an interactive, non-`--bare` terminal session on Claude Opus 4.8, Claude Sonnet 5, Claude Fable 5, or a later version of those families.